Two questions can come up about a string like `claude-opus-4-8`, the Claude API ID of Claude Opus 4.8. One is about time: what stage of its lifecycle the model is in and what Anthropic has committed to on retirement. That answer is on the Claude Platform page "Model deprecations". The other is about naming: how such an ID functions, and how aliases and pinned snapshots work. For that, the page to read is "Model IDs and versioning".